The finance sheet for a greeting-card verse generator predicts savings from leaving Claude Sonnet 4.6, based purely on the cheaper rate of Claude Sonnet 5.6. The generator uses the Messages API, raises a randomness setting for variety, and has never requested any reasoning.

That forecast needs a correction. The price per token on Claude Sonnet 5.6 is lower than on Claude Sonnet 4.6, but the same text produces about 30 percent more tokens, so the estimate has to account for both.

The request needs changes too. The biggest difference is that thinking is always on in Claude Sonnet 5.6, even in requests that don't ask for it. Sampling parameters return errors, so the developer removes `temperature`, `top_p` and `top_k`. Thinking budgets and forced tool use return errors as well. To control how much Claude Sonnet 5.6 thinks, the developer sets `effort` inside `output_config`.